`SELF_HOSTED_AGENT_PROXY_BLOCK_DANGEROUS_CLOUD_CALLS` is an environment variable that turns on blocks for cloud calls in Claude Code's self-hosted Agent Proxy. Set it before you add a secrets file entry that uses the proxy's own AWS or Google Cloud identity:

```
SELF_HOSTED_AGENT_PROXY_BLOCK_DANGEROUS_CLOUD_CALLS=all
```

If sessions need calls that `all` blocks, set it to a list of block types instead. The blocks are off by default and are best effort, so rely on the identity's permissions as the limit.